Sometimes the evidence gathered on a defect backs two explanations equally well. Reporting that openly tells the reader something true: what is on hand does not distinguish the candidates, and a specific test would. Picking one for the sake of tidiness would discard that information. Claude for Manufacturing's root-cause-capa skill therefore instructs Claude to keep both candidates in such cases, holding that "A stated tie is a real finding."